**I tail `cma-server` for every problem on my self-hosted Claude Managed Agents Compose stack. Isn't that the only log that matters?**

It is one of three, and the symptom decides which to open:

```bash
docker compose logs migrate
docker compose logs -f cma-server
docker compose logs sandbox
```

Read the `migrate` log when the server never comes up, since that one-time container creates the database tables and has to succeed first. The `cma-server` log is right when the readiness check stays `degraded`, when every turn fails, or when the `database` check is `failed`. Open the `sandbox` log for the workers, which run sessions in sandbox containers, for example when the agent replies but its tool call never finishes.